**Q: My fixed-length chunks keep chopping headers and sentences at the edges. Someone suggested letting chunks overlap, but isn't duplicated text just waste?**

Overlap does duplicate some text, but the trade-off is usually worth it. Size-based chunking, where a document is cut into pieces of roughly equal length for RAG (Retrieval Augmented Generation), loses context at the cut points. With an overlap strategy, each chunk also includes some characters from its neighboring chunks, so important information isn't lost at chunk boundaries and every chunk arrives with more context. In an example from the Claude Academy course "Claude with Amazon Bedrock", widening a chunk this way lets it keep the whole Section 1 and Section 2 headers. The course's Python function `chunk_by_char` controls the amount with a `chunk_overlap` parameter, which defaults to 20 characters.